**Q: I assumed a custom Claude Code slash command has to start with a YAML header. Is that required?**

No, the header is optional. According to the command-development skill in Anthropic's plugin-dev toolkit, a slash command is a Markdown file with optional YAML frontmatter, meaning a block of configuration fields placed between two `---` lines at the top. Fields such as `description`, `argument-hint` and `allowed-tools` go there. Below it comes the command's prompt content, which can contain arguments, file references and bash execution. The skill's quick reference shows the layout like this:

```markdown
---
description: Brief description
argument-hint: [arg1] [arg2]
allowed-tools: Read, Bash(git:*)
---

Command prompt content with:
- Arguments: $1, $2, or $ARGUMENTS
- Files: @path/to/file
- Bash: !`command here`
```